**You were handed a Microsoft Foundry API key**

To make a self-hosted Claude Managed Agents server with `inference.provider: foundry` use the key, place it in the server's environment. In the Compose stack that means passing a variable to the server. On Kubernetes it means adding the variable to the `cma-server-upstream` Secret, which goes by a different name if your server values file has `earlierNames: true`. In both installs the variable is `ANTHROPIC_FOUNDRY_API_KEY`.